**Decision guide: which Enginy skill to use on a campaign**

The Enginy plugin in the Claude marketplace, which handles B2B prospecting and outreach, comes with six skills: ai-message-builder, ai-research-builder, ai-snippet-builder, build-targeted-lead-list, campaign-angle-finder and campaign-performance-analyzer. This guide covers three of them, following the descriptions in Enginy's listing.

**If the approach to a buyer is undecided, use campaign-angle-finder.** It sets three campaign angles, meaning three ways of approaching the same buyer, against each other. Each angle gets its own opening line, its own pain point and its own reason to reach out.

**If prospects are dropping out and the cause is unclear, use campaign-performance-analyzer.** Its job is to find where a campaign loses prospects. Drawing on Enginy campaign data, it compares engagement and replies across the campaign's steps, identifies the weakest point, and supports the choice of what to test next.

**If only one line needs to be personal, use ai-snippet-builder.** It personalizes a single line across a sequence. The AI snippets it creates are reusable and can serve as opening lines, proof points or buying signals. A fallback covers the case where a detail is missing.

Opening lines appear in two of these skills, for different purposes. In campaign-angle-finder, an opening line is one part of an angle being compared with two others. In ai-snippet-builder, an opening line is one of the things that a reusable snippet can personalize across a sequence.